**Doesn't the SDK refresh `ANTHROPIC_AUTH_TOKEN` for me? I figured I could export my Claude admin token once and forget about it.**

Nothing renews the token in that variable, and the `org:admin` access token is short-lived. You'll notice when Admin API requests begin returning 401.

First, run the export again. It fetches a new token if the old one has expired:

```bash
export ANTHROPIC_AUTH_TOKEN=$(ant auth print-credentials \
  --profile admin --access-token)
```

If the 401 responses continue, sign in again with the same `ant auth login` command you used originally, for example `ant auth login --profile admin --admin`, and then repeat the export so the shell holds the new token.